While Claude works through several tasks in the background, Mei needs a long build running too. No reasoning is involved, just a command, so she opens yet another terminal pane and flips between it and her session list.

Claude Code's agent view can hold that command next to the sessions. Agent view is the research-preview screen opened with `claude agents`. In the dispatch input at the bottom, a prompt of the form `! <command>` runs a shell command as a background job instead of starting a Claude session:

```
! make build
```

The job appears as its own row in the list. Mei can attach to the row to watch the build and detach to go back to her other sessions. Without the `!` prefix, the same text would be dispatched as a prompt to a new Claude session.